**Letting Claude call an MCP tool without a permission prompt**

Ask for a dice roll in an interactive `claude` session, and Claude Code pauses for your approval before calling `roll_dice`, a tool from an MCP server registered as `quickstart`. That pause can be skipped for a specific tool by naming it on the command line, using Claude Code's full name for it, `mcp__quickstart__roll_dice`. The option that grants this advance approval is `--allowedTools`, shown here with `claude -p`, which runs one prompt non-interactively:

```bash
claude -p "Roll three 20-sided dice using the quickstart server and tell me each roll and the total." --allowedTools "mcp__quickstart__roll_dice"
```